For AI-powered search across peer-reviewed scientific research papers, the Claude marketplace lists a plugin named Consensus. The search comes through an MCP server that carries the same name, and the marketplace entry sums up the offering as "Consensus MCP server for AI-powered search across peer-reviewed scientific research papers". Someone looking for this plugin can find its page at claude.com/marketplace/plugins/consensus.